`parsed_output` is where the Anthropic Python SDK puts the parsed Pydantic model after a `client.messages.parse()` call. Filling it is the last of four steps. Earlier, the SDK transforms the schema of the model passed as `output_format`, sends that schema as `output_config.format` (the request field for JSON outputs on the Claude API), and validates the response. With `claude-opus-5-6`, a sales email and a `ContactInfo` model, `print(response.parsed_output)` shows:

```text
name='John Smith' email='john@example.com' plan_interest='Enterprise' demo_requested=True
```

```python
class ContactInfo(BaseModel):
    name: str
    email: str
    plan_interest: str
    demo_requested: bool
```